**Code review: a PDF summary request in fast mode (Claude API, C# SDK)**

The submitted change sends a base64-encoded PDF to `claude-opus-5-5` using Anthropic's C# SDK.

```csharp
var response = await client.Messages.Create(new MessageCreateParams {
    Model = "claude-opus-5-5", MaxTokens = 4096,
    Speed = Speed.Fast,
    Messages = [new UserMessageParam {
        Content = new List<ContentBlockParam> {
            new DocumentBlockParam { Source = new Base64PdfSource { Data = base64String } },
            new TextBlockParam { Text = "Summarize this PDF" },
        },
    }],
});
```

**Fast mode: approved.** The author asked whether the call should move to `client.Beta.Messages`. It can stay where it is. Assigning `Speed.Fast` to `Speed` on the non-beta `MessageCreateParams` and calling `client.Messages.Create` is the way to enable fast mode.

**Missing media type: not a bug.** Another reviewer noticed that no MIME type is given. `Base64PdfSource` takes care of that, setting `MediaType` to `"application/pdf"` and `Type` to `"base64"`, so `Data` is all this code supplies.

**Future inputs: note for later.** The ticket mentions documents arriving in other forms. `DocumentBlockParam` can stay, because its source is the `DocumentBlockParamSource` union. Alongside `Base64PdfSource`, the union includes `UrlPdfSource`, `PlainTextSource`, `ContentBlockSource` and `FileDocumentSource`.

**Cost-quality control: suggestion.** If the team later wants to tune cost against quality, that is done with an effort level (`Effort.Low`, `Effort.Medium`, `Effort.High` or `Effort.Max`) combined with `Thinking = new ThinkingConfigAdaptive()`, which are separate settings from `Speed`.